**Telling implementation error codes from specification codes in MCP**

A code such as `-32020` (`HeaderMismatch`) was assigned by the MCP specification, which hands out numbers in sequence from `-32020` through `-32099`. A code between `-32000` and `-32019` has no specification-defined meaning and never will, since that block belongs to implementations. According to the MCP Events extension proposal, SEP-3415 (created 2026-10-05), these two blocks are how the core specification partitions the JSON-RPC implementation-defined range.